**`docker compose up --build -d` for the hosted research agent (tier 1b)**

In the Claude Cookbook notebook "Hosting your agent" (published May 22, 2026), this command starts tier 1b, the hybrid Docker setup for a research agent built with the Python Claude Agent SDK. Run from `hosting/docker`, it builds the `research-agent` image and starts a container. That container runs a long-lived FastAPI server, `hosting/server.py`, which answers on `http://localhost:8000`. The server has no authentication of its own; auth is left to a gateway.

```bash
cd hosting/docker && docker compose up --build -d
```